For several months running, the same kind of small gap has shown up in a construction firm's month-end check, and nobody can say where it comes from. Dmitri, the staff accountant, also has an amount a supplier contests and a check that never cleared.

All three belong in Category 3, Requires Investigation, in the reconciliation skill of Anthropic's finance plugin (anthropics/knowledge-work-plugins). That category is for reconciling items that cannot be immediately explained. It includes unidentified differences, meaning variances with no obvious cause; disputed items, meaning amounts contested between parties; aged outstanding items that have not cleared within expected timeframes; and recurring unexplained differences, where the same type of difference appears each period. The skill's action for these items is to investigate the root cause, document the findings, and escalate if unresolved. Dmitri writes up what he finds for each and escalates any he cannot resolve.